A research director at a coatings company worries that signing a partner's confidentiality agreement could restrict knowledge his lab already had or works out on its own. He asks counsel which exceptions the draft should contain.

The screening checklist of the triage-nda skill, in the Legal plugin of Anthropic's knowledge-work-plugins repository, says all five standard carveouts, or exceptions, should be present in a non-disclosure agreement.

Public knowledge covers information that is or becomes public through no fault of the receiving party. Prior possession covers what the receiving party already knew before disclosure. Independent development covers information developed without use of or reference to the confidential information. Third-party receipt covers information rightfully received from a third party without restriction. Legal compulsion is the right to disclose when law, regulation or legal process requires it.

Prior possession and independent development answer his concern.